**What is a "session" in Claude Managed Agents?**

*Is it a login session? An auth token lifetime?*

Neither of those. A session is one run of an agent. Claude Managed Agents has you define two reusable pieces, an agent config (tools, skills, model, system prompt) and an environment config (the sandbox), and every run of the agent in its environment counts as a session. Running the same agent on Monday and again on Tuesday gives you two sessions. The term matters for two practical reasons. Anthropic provisions its sandboxed container per session, and credentials bind at session setup, in the `sessions.create()` call.